**`client.messages.create` with `search_flights` and `search_hotels` (Python SDK)**

`client.messages.create` takes several strict tools in one Claude API request. Each definition carries its own `"strict": True`, and each schema is an object with separate `properties`, a `required` list and `"additionalProperties": False`. This call gives `claude-opus-5-6` two such tools:

```python
client = anthropic.Anthropic()
response = client.messages.create(
    model="claude-opus-5-6",
    max_tokens=1024,
    messages=[
        {
            "role": "user",
            "content": "Help me plan a trip from New York to Paris for 2 people, departing June 1, 2026",
        }
    ],
    tools=[
        {
            "name": "search_flights",
            "strict": True,
            "input_schema": {
                "type": "object",
                "properties": {
                    "origin": {"type": "string"},
                    "destination": {"type": "string"},
                    "departure_date": {"type": "string", "format": "date"},
                    "travelers": {"type": "integer", "enum": [1, 2, 3, 4, 5, 6]},
                },
                "required": ["origin", "destination", "departure_date"],
                "additionalProperties": False,
            },
        },
        {
            "name": "search_hotels",
            "strict": True,
            "input_schema": {
                "type": "object",
                "properties": {
                    "city": {"type": "string"},
                    "check_in": {"type": "string", "format": "date"},
                    "guests": {"type": "integer", "enum": [1, 2, 3, 4]},
                },
                "required": ["city", "check_in"],
                "additionalProperties": False,
            },
        },
    ],
)
```